A slide's title should state its takeaway, its body should support that takeaway, and the slide should carry only one idea. Claude is given this convention for PowerPoint decks that it produces as files during headless managed-agent runs, where no Office app is open. It comes from the `pptx-author` skill in Anthropic's financial-services repository, whose conventions mirror the live-Office skill named `pitch-deck`.